An admin whose infrastructure lives in AWS, and who runs no LLM gateway, can have the Claude Office add-in authenticate directly to AWS Bedrock. Two things get provisioned: an IAM OIDC identity provider and a role. The add-in manifest then identifies the role through `aws_role_arn` and the region through `aws_region`. Within the `/claude-for-msft-365-install:setup` wizard, this direct-to-AWS option is the path named `bedrock`.